Two minutes after cancelling a leaked credential, the on-call engineer at a ski-resort booking site is asked whether a thief would now be fully cut off from the lift-pass servers that Claude queries. The honest answer depends on timing.

The site uses an MCP tunnel in Claude Enterprise, and an Owner revoked a connect token under **Connect tokens** on the tunnel's page in claude.ai. From that point the token can't open new connections. Connections that were already open last a little longer: they end within about 5 minutes. During an outage of Anthropic's token check, they end within 1 hour.

The engineer can therefore report that new connections are blocked and that existing ones may remain for that window. The team doesn't wait for those connections to end before continuing with the rest of the leak response, such as checking certificates and deploying new connect tokens.